**Can I swap in the customer's token for all of our Claude API traffic and drop the service account?**

You can't, because the token's reach is limited. A Claude Platform Linked billing customer's OAuth access token (Claude Platform OAuth, beta) is accepted only on:

- `/v1/messages`
- `/v1/chat/completions`
- `/v1/messages/count_tokens`
- the Models endpoints

Anything outside that list has to be sent as your operator service account. The same goes for every request that you pay for yourself, whichever endpoint it targets. Plan on keeping both credentials: the customer's token for their calls on the endpoints above, and your operator service account for the rest.